**The Oracle AI Data Platform Workbench Engineer Agent: An Overview**

Oracle makes a plugin for Claude Code called the Oracle AI Data Platform Workbench Engineer Agent, which is listed in the Claude plugin marketplace. AIDP is the abbreviation for Oracle AI Data Platform, and the plugin is an engineer agent for AIDP Workbench. It consists of 37 skills, and its stated purpose is to operate the full Spark/Delta lakehouse in natural language.

*From a request to a query.* The marketplace listing names two capabilities related to querying. The agent discovers the user's catalog and places what it finds into a grounding cache. It also turns plain English into Spark SQL, and the listing describes that SQL as accurate.

*The lifecycle.* Writing queries is only part of the job, because the agent also runs the lifecycle of the lakehouse. Oracle's listing names these operations:

- the statements CREATE, INSERT, UPDATE, DELETE and MERGE
- the commands OPTIMIZE and VACUUM
- time-travel

*How it runs.* The plugin works through `aidp`, the official Oracle command-line interface (CLI).

Three components are therefore worth keeping apart. Claude Code is where the plugin is installed, the `aidp` CLI is what the plugin runs via, and the Spark/Delta lakehouse of AIDP Workbench is what it operates.